Halfway through restoring a large photo archive from backup, a wedding studio's assistant is asked how far along it is. The custom `restore_archive` call was acknowledged minutes ago, and the developer wants to pass along a count without closing the call.

Async tools on the Claude Messages API call this a progress update: a late result that is also a running result. "Late" means it comes after the first result for the same call, and "running" means it has `status: "running"`.

```json
{ "type": "tool_result", "tool_use_id": "toolu_01", "content": "Restored 600 of 1,400 photos.", "status": "running" }
```

The block reuses the original call's `tool_use_id` and keeps the call open. Leaving out `status` would make it a final result, which ends the call, so that form is saved for the finished restore.

The request needs `{ "type": "wait_20261101", "name": "wait" }` in `tools` and a supporting model: Claude Opus 4.8 or newer, such as `claude-opus-5-6`. No beta header of its own is required.